# The task-management skill in the productivity plugin

Anthropic's GitHub repository anthropics/knowledge-work-plugins contains a productivity plugin, designed primarily for Cowork, Anthropic's agentic desktop application, and also usable in Claude Code. One part of that plugin is the task-management skill, a set of instructions stored at `productivity/skills/task-management/SKILL.md`. The skill keeps task management simple: tasks are tracked in one Markdown file, `TASKS.md`, which Claude and the user share and can both edit.

The skill's front matter names it and states when it applies:

```
---
name: task-management
description: Simple task management using a shared TASKS.md file. Reference this when the user asks about their tasks, wants to add/complete tasks, or needs help tracking commitments.
user-invocable: false
---
```

The front matter marks the skill `user-invocable: false`. Its description lists three occasions for referring to it: a question about the user's tasks, a wish to add or complete tasks, and a need for help tracking commitments.

On the location of the file, the instruction is stated in bold: "Always use `TASKS.md` in the current working directory." When the file is present, Claude is to read from it and write to it. When it is absent, Claude is to create it from the skill's template, copied exactly and with no example tasks filled in:

```markdown
# Tasks

## Active

## Waiting On

## Someday

## Done
```

A newly created file therefore has one top-level heading, `# Tasks`, and four empty sections in the order Active, Waiting On, Someday and Done.